A script that Claude Code ran on Yusuf's Linux workstation hit a filesystem restriction. Yusuf, a site reliability engineer, was puzzled because he had deliberately switched Bash isolation off in his settings:

```json
{
  "sandbox": {
    "enabled": false
  }
}
```

With `sandbox.enabled` set to `false`, which is also its default, Claude Code runs Bash commands unsandboxed by default. There is an exception on Linux and WSL2: some filesystem limits still apply while the environment variable `CLAUDE_CODE_SUBPROCESS_ENV_SCRUB` is set to `1`.

Yusuf should therefore check whether that variable is `1` in the environment Claude Code runs in. If it is, setting `enabled` to `false` doesn't remove every filesystem limit on his machine. He should also check whether his organization sets `sandbox.enabled` in managed settings, since the managed value applies when it does.